An agent's budget, approvals, and tool settings stop short of one kind of request: a Claude API call that code inside a `limited` cloud sandbox sends with an API key or access token from the organization running the session. Such a request can succeed while none of those controls govern it. That gap explains why, in the Claude Managed Agents beta, a call that still works after migration is no candidate for staying put. Calls made with the session organization's key belong outside the sandbox, for instance in a narrow custom tool your application runs, and the key should be removed.